**Matching deal, finance, dataset, and document work to a Cowork plugin**

Reviewing documents, flagging risks, and tracking compliance map to the Legal plugin among those Anthropic open-sourced for Cowork. For querying, visualizing, and interpreting datasets, the match is Data. Financial analysis, model building, and tracking of key metrics go to Finance, while prospect research, deal prep, and work that follows the user's own sales process go to Sales. Each is a Cowork plugin, meaning a package that can combine skills, connectors, slash commands, and sub-agents for Claude.